**Q: I asked Claude to "write a short story about a character who discovers a hidden talent." That seems perfectly clear to me, so why isn't the result what I pictured?**

The request reads clearly, but it settles very little. With that prompt, Claude could go in countless directions. The story might run 200 words or 2,000 words. It might have a single character or five of them. The talent, and the way it gets discovered, could be almost anything. All of those stories satisfy the sentence you wrote, so every one of those choices is left to Claude's interpretation. If you pictured a certain length, cast or kind of discovery, put it in the prompt as a guideline so Claude has a clearer target.